Built-in agent tool names such as `bash` and `read` are unavailable to custom tools in Claude Managed Agents (beta). A custom tool is one that your code runs, for example a self-hosted sandbox worker forwarding calls to an MCP server. If that server publishes its own `bash` or `read`, the declaration needs a different `name`. The SDK's MCP helpers keep the server's names as they are, so the renaming falls to you, and the new name has to match the tool that the worker registers.